A holiday shopping assistant has finished its run, and administrator Ben wants the project retired from active use in the Claude Console. The team still wants its history kept for next year's planning.

Archiving fits this case. The assistant has its own Workspace, a space that separates API resources by use case, and archiving is meant for a Workspace that is no longer needed but whose historical data should be retained. Ben navigates to the Workspaces page, clicks the ellipsis next to the Workspace, and confirms that he wants to archive it.

He should check what still depends on its keys first. Archiving a Workspace archives all API keys in that Workspace, and the action cannot be undone. The default Workspace is an exception and cannot be archived.